**Q: Quick check: removing an external key config from our Anthropic organization is a plain HTTP DELETE on the config's URL?**

Yes. Delete External Key, part of Anthropic's beta Organization API, deletes an external key config, and it uses the `DELETE` method with the config's ID in the path:

```
DELETE /v1/organizations/external_keys/{external_key_id}
```

Three endpoints share that path, and the HTTP method decides which one you reach. A `GET` retrieves the config (Get External Key), a `POST` partially updates it (Update External Key), and a `DELETE` deletes it. If you want to review your organization's configs before deleting one, `GET /v1/organizations/external_keys` lists them.